**Swapping an organization-level list for an account-level one**

You want the bucket's project to accept grants to your own members and to the accounts that Enterprise Frontier Safeguards (EFS, beta) customer-owned storage requires, but the Google Cloud constraint in force can only list whole organizations. One solution moves the restriction to a constraint that handles single accounts. Enforce `constraints/iam.managed.allowedPolicyMembers` on that project first, with your organization and the required accounts in it. After that, override the organization-only constraint, `constraints/iam.allowedPolicyMemberDomains`.